A supermarket chat assistant answers questions about the weekly deals flyer. The flyer was uploaded to Claude Platform with a seven-day lifetime. On the eighth morning, every question that includes it starts failing, although nobody changed the code.

The cause is expiry in the Claude Files API. A file uploaded with `expires_in_seconds` expires after that many seconds, and a Messages API request that references an expired file fails. The assistant is still sending last week's `file_id`.

An expiry can't be changed after upload, so the remedy is a new upload and a switch to its ID. With the Anthropic Python SDK 0.124.0 or later:

```python
import anthropic
from pathlib import Path

client = anthropic.Anthropic()
flyer = client.files.upload(
    file=Path("flyer.pdf"),
    expires_in_seconds=604800,
)
print(flyer.id, flyer.expires_at)
```

Saving `expires_at` with the ID lets the app replace the flyer before requests begin to fail.